**The lifecycle of a streamed Claude response**

A streamed response from the Claude Messages API arrives as a sequence of events, and there are six types of them: `message_start`, `content_block_start`, `content_block_delta`, `content_block_stop`, `message_delta` and `message_stop`. Three describe the message as a whole, and three describe the content blocks inside it.

Two of the message-level events act as bookends. `message_start` fires once, at the beginning, and contains the message metadata. `message_stop` also fires once, at the end, and signals that the message is complete.

A content block is one piece of the response, such as a run of text or a `tool_use` request. Each block has its own small lifecycle. `content_block_start` fires when the block begins, `content_block_delta` fires for each token or chunk with an incremental update, and `content_block_stop` fires when the block finishes.

The remaining event, `message_delta`, holds updates that apply to the whole message. It is where the `stop_reason` and the usage information appear.

Code that uses the Claude TypeScript SDK does not have to assemble these events into a message by hand. After iterating the stream, it can call `finalMessage()` to get the complete message, token usage included:

```typescript
const stream = client.messages.stream({
  model: "claude-opus-5-6",
  max_tokens: 64000,
  messages: [{ role: "user", content: "Hello" }],
});

for await (const event of stream) {
  // Process events...
}

const finalMessage = await stream.finalMessage();
console.log(`Tokens used: ${finalMessage.usage.output_tokens}`);
```